**Reading my run logs, I see `Clicked.` as a tool result, and I never wrote that string. Where does it come from?**

The SDK builds it. In the computer toolset (beta, Python and TypeScript Claude SDKs), your driver is the class that operates the desktop. When a driver tool such as `left_click` returns nothing, Claude reads a short confirmation:

```typescript
protected override async left_click(
  ctx: BetaToolsetCallContext,
  input: BetaComputerLeftClickInput
): Promise<void> {
  await this.display.click(input.coordinate, input.text);
}
```

Here `display` is your own desktop object. If you have something to add, the tool can return one line of text instead. Claude then reads the confirmation first and your line after it, in a text block of its own. This applies to every tool except `screenshot`, `zoom`, and `cursor_position`, which return typed results.